**Q: I head a lab and honestly have no spare time. My postdocs can learn Claude Code. Is there any case for me learning it too?**

Professor Daniel MacArthur of the Garvan Institute of Medical Research made that case in a Q&A with Anthropic. He said many research leaders had told him they were too busy to try it but were excited about their postdocs using it.

MacArthur's response was that research leaders are the people who can benefit the most. They already have deep experience in carefully designing research questions and interpreting complex results, which he called exactly what's needed when working with agent-based approaches. He added that it was hard to imagine a higher-leverage activity "right now" for a lab head than spending a few afternoons getting up to speed with a system like Claude Code.